Before uploading findings to Anthropic in Enterprise Frontier Safeguards (beta), ask five questions about the object. Is it plain JSON? Is it 256 kB or smaller? Does every key occur only once? Will it use the bucket's default encryption? Is it free of a byte order mark? The last check matters most to users of Windows PowerShell 5.1, since that version inserts the mark and the marked file then counts as if no answer had been sent. All five conditions belong to the validity rules for a Safety Case response file.